**Q: We already pull Anthropic's list for zero data retention. Do we have to build a new integration to fetch the eligibility list for EFS, and when do we get access?**

No new request code is needed. The requests for Anthropic's eligibility list are the same for Enterprise Frontier Safeguards (EFS) as for zero data retention (ZDR).

Access depends on two conditions: your platform is approved, and it has accepted the EFS terms. After that, download each version of the list once and store that version's ID. Onboarding calls for the newest version, and the version matters later too: when you mark a customer's user profile in the Claude Console, the **Eligibility list version** selection should be the one you matched against.